**Narrowing sessions to one organization**

*I use `organization_ids[]` on the Activity Feed and expected it on every list, including local sessions. Where does it actually exist, and which ID format does it take?*

The Compliance API offers the `organization_ids[]` filter in three places: Activity Feed queries, chats and messages retrieval, and the remote session list. In each, it accepts either the bare organization `uuid` from List organizations or the `org_`-prefixed form, so you can send whichever you have stored.

The local session list is the exception and has no organization filter. Session records carry `organization_uuid`, which equals the `uuid` from List organizations, so you can group or filter sessions on that field in your own code.